**`usage_report/messages`**

`usage_report/messages` is the path of the Messages Usage API, part of the Usage & Cost Admin API, under `https://api.anthropic.com/v1/organizations`. It takes the query parameters `starting_at`, `ending_at`, `bucket_width` (for example `"1d"`) and `limit`. Timestamps are in UTC, formatted as `%Y-%m-%dT%H:%M:%SZ`. In this Python example, `client` is the Claude Cookbook's `AnthropicAdminAPI` wrapper, whose `_make_request` method sends an authenticated GET, and `start_time` and `end_time` are UTC datetimes.

```python
params = {
    "starting_at": start_time.strftime("%Y-%m-%dT%H:%M:%SZ"),
    "ending_at": end_time.strftime("%Y-%m-%dT%H:%M:%SZ"),
    "bucket_width": "1d",
    "limit": 1,
}
client._make_request("usage_report/messages", params)
```